**Keeping a Claude Code skill in the conversation, or moving it out**

Since the December 4, 2026 release of Claude Code, version 2.1.337, a skill in progress can be sent to the background from a Desktop, cloud or Remote Control session, unless the session runs on a third-party provider. The control for this is labelled "Run in background". When a particular skill should remain in the conversation instead, its frontmatter needs one line, the `background` field set to false:

```yaml
background: false
```